Before acting on a suggested promotion or price change, a seller can look at a margin preview, and the suggestion itself stays inside the store's guardrails. The same seller can hand over material to repair catalog data or strengthen a listing, get a campaign draft that sets out budget, placements, and audiences, and read a daily digest flagging items like order exceptions, slow movers, and low stock. All of this comes from the merchant agent in Claude for commerce, an open-source blueprint for commerce agents on Claude.